Standard SSE (server-sent events) streaming and the Claude API's request body shape are both available on AWS-managed infrastructure through Claude in Amazon Bedrock. A body with `model`, `max_tokens`, and `messages` has the same structure in both places. What a developer has to look up is the address, which contains the AWS region in the hostname and ends in the path `/anthropic/v1/messages`. The full pattern for this `bedrock-mantle` endpoint is `https://bedrock-mantle.{region}.api.aws/anthropic/v1/messages`.